**Why the same 1920×1080 image passes on one Claude model and fails on another**

A 1920×1080 image fits the high-resolution tier but would be downsized to 1456×819 on the standard tier. When the image must keep its dimensions, the Messages API considers the limits of all models named on the request and rejects it if resizing would be needed. The guarantee of no resizing extends to all modes of the server-side fallback beta. You opt in by adding `"transformations": { "oversized_image": "error" }` to the image block.